No file storage is needed to get answers from Claude that cite passages in supplied documents, and the capability integrates with Anthropic's Messages API. Anthropic credits this combination with making the approach flexible and easy to use. The feature with these properties is Citations, which the company announced on June 23, 2025 as a way to ground answers in source documents.